**How to create a skill for a Claude Code plugin, following plugin-dev's skill-development skill**

The plugin-dev plugin in the anthropics/claude-plugins-official repository includes a skill called skill-development. A skill, in this sense, is a package made of a required SKILL.md file and optional bundled resources. The skill-development skill sets out eight steps for making one: understand use cases, plan resources, create structure, write SKILL.md, add resources, validate, test, and iterate.

Start with thinking rather than files. The first step is to identify concrete examples of how the skill will be used. The second is to decide, from those examples, which scripts, references and examples the skill needs. Neither step creates anything on disk.

Once the plan exists, make the folders with one command:

```
mkdir -p skills/skill-name/{references,examples,scripts}
```

Replace `skill-name` with the name of the skill being built. The command produces the skill's folder under `skills/` together with its `references`, `examples` and `scripts` subfolders.

Next, write SKILL.md. Its frontmatter, the YAML block at the top of the file, carries a description written in the third person and containing trigger phrases, the words a user would say when the skill applies. The body below it stays lean, at 1,500-2,000 words, and uses the imperative form. SKILL.md also points to the supporting files. After that, fill `references/`, `examples/` and `scripts/` as needed.

The remaining three steps, validate, test and iterate, check the finished skill and improve it.